**`registration_endpoint` and open registration**

`registration_endpoint` must appear in the OAuth metadata of any connector (remote MCP server) that users sign in to from the Claude for M365 add-ins on Bedrock, Vertex AI, Foundry, or an LLM gateway. It has to accept dynamic client registration, as in RFC 7591, for a public client with no secret. A client ID registered in advance cannot be supplied, because `mcp_servers` has no field for one. For a server in `mcp_servers` that lacks open registration, put a static credential in the entry's `headers` instead.